What has to change when an existing slow custom tool should stop blocking Claude on the Claude Messages API? Its definition stays as it is. The `tools` list gains the wait tool beside it:

```json
"tools": [
  {
    "name": "run_tests",
    "description": "Run the test suite of one package. A run takes minutes.",
    "input_schema": { "type": "object", "properties": { "package": { "type": "string" } }, "required": ["package"] }
  },
  { "type": "wait_20261101", "name": "wait" }
]
```

The application then replies to a `run_tests` call twice: first with a `tool_result` whose `status` is `"running"`, and afterward with another `tool_result` for that call. A call handled this way is an async call, the core of the async tools feature.